Coding, agentic work and exploration (calling tools again and again, searching the web in detail, searching a knowledge base) share one recommended first setting on Claude Opus 4.7: `xhigh` effort. Budget for noticeably more tokens than a run at `high` would consume. Because the API default for Claude Opus 4.7 is `high`, a Messages API request has to set `output_config.effort`, the control for token spending, to `"xhigh"` explicitly to get this level.